A value like `{"type": "low"}` in an agent's returned `model` object sits beside `id`, `inference_geo` and `speed`. That is how the sample response from the Claude API's Create Agent endpoint (Managed Agents beta, `POST /v1/agents`) represents the setting, as an object with a `type` key. The example request expresses the same setting as a bare string, shown below for `claude-opus-5-5`. In both directions, the field is called `effort`.

```json
"model": {"id": "claude-opus-5-5", "effort": "high", "speed": "standard"}
```